**Google Cloud endpoint for Claude Opus 5.6: does mine have to change?**

That depends on your current model and how you call it. If you use Claude Models on Google Cloud (Google managed) and you're migrating from Claude Opus 4.6, Claude Opus 4.5, or Claude Opus 4.1, use a global or multi-region endpoint for Claude Opus 5.6. Check what your client is configured with, and switch if it's neither type.

The checklists for other starting models, such as Claude Opus 4.7 or Claude Sonnet 5, don't list this step. Because you're on a cloud platform, also confirm that it offers Claude Opus 5.6 and that you meet the model's data retention requirement.